On a new hire's first morning at a game studio, his freshly installed Claude Desktop on third-party (3P) opens but can't start a chat. Teammates with older installs are working normally. Last week, the network team blocked `downloads.claude.ai`.

The block explains it. Without that host, chats, tasks, and Code sessions can't start on a device that hasn't yet downloaded two components: the VM workspace bundle and the Claude CLI binary. The teammates already have both, but they are exposed too. App updates often change one or both components, and the app then downloads the new versions from the same host.

The fix for devices that use the standard installer is to allow `downloads.claude.ai` on the perimeter firewall. Devices installed with the offline installer variant aren't affected by this problem, because that variant includes both components in the installer package.